On a machine with both workload identity federation variables and an active profile on disk, a Python Claude API client given no credential in code can authenticate differently in `anthropic` v2 than in v1. The older version preferred the profile whenever an `active_config` file existed or `ANTHROPIC_CONFIG_DIR` was set, while v2 prefers federation. Naming the profile explicitly keeps it in use, provided `ANTHROPIC_API_KEY` and `ANTHROPIC_AUTH_TOKEN`, which rank higher still, are unset. The variable for that is `ANTHROPIC_PROFILE`.